A platform engineer at a game studio runs Claude through Amazon Bedrock for one team and Google Cloud for another. He has two questions about Claude Code's model menu. Can it show models by those cloud providers' identifiers, and would doing so remove the models that appear by default?

Both answers come from the `modelPicker` setting, which defines the ordered, labeled set of models that developers see under `/model`. The set can include Amazon Bedrock model IDs and Google Cloud model IDs. It can also be applied in either of two ways: added to the built-in lineup, or replacing it. If he wants the cloud entries to sit alongside the built-in models, he adds them. If he wants developers to see only the studio's own list, he replaces the built-in lineup with it.